**We've got several agent deployments now and want to move past the basics. How should we contain each agent at runtime?**

Give each agent its own sandboxed execution environment. That is the Enterprise-tier capability for resource boundaries in Anthropic's guide "Zero Trust for AI agents," and Enterprise is the tier the guide says most organizations with significant deployments should target. In practice it has three parts. Agents run in containers whose capabilities are restricted. The container runtime is one like gVisor, which adds filtering of syscalls (system calls). Mounted volumes and network access are limited. These measures strengthen the Foundation-tier control, identity-based isolation of agent workloads, and do not replace it.